Clarity Insights Skills - Automations.app is a plugin listed on the Claude marketplace at claude.com. It bundles 17 Agent Skills, which its listing describes as advanced, for working with insights from Microsoft Clarity (MSFT). The listing carries an "Add to Claude" button and names individual skills, including clarity-cohort-mix-decomposition, clarity-conversion-map-contract and clarity-element-area-disambiguation.